A sheet music archive needs Claude to catalog a 350-page scanned anthology, and the developer would prefer one request to a batch of fragments. Whether that works depends on which model the app calls.

Context window size on the Claude API varies by model, up to 1M tokens. Most Claude models have the 1M-token window, and some have 200k. The cap on images and PDF pages follows that split: a single request can include up to 600 images or PDF pages, but only 100 on a model with a 200k-token context window.

At 350 pages, the anthology is under the cap on a 1M-token model. On a 200k-token model it needs at least four requests. The All models table lists each model's context window and output limit. A scan this large might also reach request size limits before the token limit.